Claude Meetings, which Anthropic introduced in beta on November 12, 2026, remains useful after a video call ends. Users can go back later to meetings they were part of and ask Claude about them. They can also add Claude to the next meeting, which they do from their calendar in claude.ai.